A backend engineer at a logistics firm is reading the guide for Anthropic's Java client library and spots a sentence she finds confusing. She clones the GitHub repository to fix the wording herself, then wonders which file she should edit.

The documentation for the Anthropic SDK for Java, the library that gives Java applications access to the Claude API, lives at platform.claude.com/docs/en/api/sdks/java. The CONTRIBUTING.md file of the anthropics/anthropic-sdk-java repository gives one route for improving it: "To suggest changes, open an issue." So she stops searching for a file to patch and opens an issue that describes the unclear sentence and the wording she proposes.